Setting Config values for only some of the people in a Claude for Government tenant or organization starts at the scope bar, the part of the Config page that states whose settings are under edit. An administrator picks a group from it and edits from there. If a group is missing, the directory may not have pushed it yet, since groups show up only after the identity provider sends them over SCIM. Groups delivered this way are called directory groups.